Raj is a contractor helping an agency roll out Claude for Government. He is the only tenant administrator so far, and his email address belongs to his consulting firm, not the agency. The agency's domain is already verified, and he is ready to link the agency's login system.

He has one of two prerequisites. Connecting single sign-on in Claude for Government requires a verified domain, and it also requires a tenant administrator whose email address is at a verified domain. Raj's address doesn't qualify. The remedy is to add an agency employee as a tenant administrator by email address, choosing someone whose address is at the verified domain, and to have that person sign in. Only after that sign-in should single sign-on be connected.